# How to remove a service account from a workspace with curl

These steps use the Claude API endpoint Remove Workspace From Service Account.

**1. Get an `org:admin` token.** The endpoint needs an OAuth access token with the `org:admin` scope and does not accept Admin API keys. There are two ways to get the token. One is a workload identity federation (WIF) rule. The other is to log in with that scope:

```bash
ant auth login --scope org:admin
```

**2. Set the variables.** Put the service account's ID in `SERVICE_ACCOUNT_ID` and the workspace's ID in `WORKSPACE_ID`. The command below reads its bearer value from `ANTHROPIC_API_KEY`. Despite that name, the variable has to hold the OAuth access token from step 1.

**3. Send the DELETE.**

```bash
curl https://api.anthropic.com/v1/organizations/service_accounts/$SERVICE_ACCOUNT_ID/workspaces/$WORKSPACE_ID \
    -X DELETE \
    -H 'anthropic-version: 2026-10-21' \
    -H "Authorization: Bearer $ANTHROPIC_API_KEY"
```

**4. Read the response.** A 200 body has this shape:

```json
{
  "service_account_id": "service_account_id",
  "type": "service_account_workspace_member_deleted",
  "workspace_id": "workspace_id"
}
```

In a real response, `service_account_id` is the tagged `svac_...` ID and `workspace_id` is the tagged `wrkspc_...` ID that your request named. The `type` is `service_account_workspace_member_deleted`. Take care when the target is the default workspace: a delete against the implicit membership there returns 200 too, yet it changes nothing and the membership stays.